**Three DM policies in the iMessage plugin for Claude Code, compared**

The iMessage channel plugin (`imessage@claude-plugins-official`) keeps its access policy in `~/.claude/channels/imessage/access.json`. The direct-message (DM) policy there governs what happens when other people text the Mac. When the file doesn't exist, the plugin falls back to `dmPolicy: "allowlist"` with nobody on the list.

| Policy | Other senders | Self-chat |
|---|---|---|
| `allowlist` (default) | Handles on the list get through | Works |
| `pairing` | Every contact who texts the Mac gets an auto-reply with a code | Works |
| `disabled` | Every message is dropped | Works |

Self-chat means texting yourself from any device signed into your Apple ID, and it always bypasses the access gate. Even `disabled`, which drops everything else, lets self-chat through. Someone who wants to be the only person reaching the assistant therefore has nothing to change: the default `allowlist` policy with an empty list is already the correct setting.

Between `allowlist` and `pairing`, the plugin's `/imessage:configure` skill recommends building an allowlist. Its reasoning starts from the fact that the plugin reads the user's personal `chat.db`, the Messages database. The user already knows the handles (phone numbers and emails) of the people they would allow, so there is no ID-capture problem to solve. In the skill's words, "Pairing has no upside here and a clear downside: every contact who texts this Mac gets an unsolicited auto-reply."